**A held `wait` call can outlast the prompt cache**

Holding a `wait` call, which means leaving it unanswered until a slow tool reports, interacts with prompt caching on the Claude Messages API. The cache lives for a limited time. When a wait in async tools runs longer than that lifetime, the cache is lost. An application that uses both features should keep the cache's lifetime in mind when it chooses how long to hold a call.